The owner of a small professional practice is working out whether an AI tool would free enough hours to justify learning it, and she wants a rough figure from someone who runs a firm. Pete Mayolo, Owner and President of Mayolo and Associates, offered one about CoCounsel, Thomson Reuters' AI platform for legal and tax professionals. "From a time-saving perspective, I can easily see it cutting the time in half, maybe even more," he said in Anthropic's case study on Thomson Reuters' use of Claude in Amazon Bedrock.

She should read the figure as Mayolo's own estimate. He said he can see CoCounsel halving the time, which is an expectation and not a reported measurement. The case study quotes him to illustrate its claim that efficiency gains are transformative for many firms.